**Q: New session three days later. Does `rfq-to-quote` lose my inquiry?**

No, the pause is saved so a new session can resume it. The `rfq-to-quote` skill in Claude for Manufacturing tells Claude to save the intake form on the Open work page with `open_questions` word for word as sent, set `paused_at_step` and `waiting_on`, and write the inquiry's line to the page's `## Open inquiries` block. On resume, Claude is to bring in the page, read that line, open the form from it and continue at `paused_at_step`. The skill says never to start the inquiry over.